**Seeing `slackbot_version` in a `ccr_agent_updated` event. Did Anthropic upgrade our Slack bot?**

That name means that the Claude Tag `enabled` setting changed on a Slack channel or workspace. The Activity Feed lists settings in `updated_fields` under its own names, and a few of them differ from the setting names. This Python lookup covers three:

```python
FEED_NAME_TO_SETTING = {
    "slackbot_version": "enabled",
    "system_prompt_addendum": "instructions",
    "guest_policy": "guest_policy",
}
```

An edit to `instructions` therefore appears as `system_prompt_addendum`, while `guest_policy` keeps its name. The event's `agent_id`, prefixed `cagt_`, identifies the channel or workspace. You get the same event whether the change came from claude.ai or from the Claude Tag API, which is in beta for Claude Enterprise organizations only.